A coding-tutor app passes students' messages to an agent that reads, edits and runs their code. The developer finds that every shell command ran with nobody checking it.

That is the default in Claude Managed Agents (beta): the agent toolset's `permission_policy` is `always_allow`, which runs each call without approval. It remains the recommendation for `read`, `glob` and `grep`, which read sandbox files and change nothing. For `bash`, `write` and `edit`, use `auto`, where the server evaluates each call. Choose `always_ask`, which holds calls for approval, on any of those three whose changes outside the sandbox cannot be undone, and on `bash` when relaying end-user text, as this app does.

```python
tools = [
    {
        "type": "agent_toolset_20260401",
        "default_config": {
            "enabled": False,
            "permission_policy": {"type": "always_ask"},
        },
        "configs": [
            {"name": "read", "enabled": True, "permission_policy": {"type": "always_allow"}},
            {"name": "edit", "enabled": True, "permission_policy": {"type": "auto"}},
            {"name": "bash", "enabled": True, "permission_policy": {"type": "always_ask"}},
        ],
    }
]
```

This Python toolset enables only those three tools.